**Deployed AI over poster projects**

"We're not so much interested in, oh, you did something that looks cool on a poster," said Dr. Peter McCaffrey of the University of Texas Medical Branch (UTMB). What his institution sought was speed and demonstrated value from AI in real practice, beyond interesting experiments. That need, at a time when McCaffrey's AI leadership role was expanding, marked the start of the University of Texas System's partnership with Qualified Health.